The cold-start interview is the first run of the Claude for Legal `privacy-legal` plugin, started with:

```
/privacy-legal:cold-start-interview
```

It asks whether the team is a controller or a processor, which regulations actually apply, and what the team will and won't agree to in a data processing agreement (DPA). Next it reads three seed documents, the privacy policy, the DPA template and one privacy impact assessment (PIA) the team is happy with, to learn real positions and house style. Users should have their public privacy policy URL, standard DPA and a reference PIA ready.